Someone configuring a podcast-publishing assistant types their hosting account's secret key into the chat, then asks for it to be wiped. The developer hesitates: the app uses Claude Opus 5.6 on the Claude API, and with preserved thinking, editing an earlier message can invalidate later thinking and cause a 400 error.

The edit should happen anyway, because safety and privacy rank above keeping thinking valid. The developer deletes the secret, or any personal data that must go, from the message that holds it and from every other message or summary that repeats it. If the text sits in a compaction block (the summary the API returns from on-demand compaction), that block is deleted and the conversation starts from the app's own summary. Finally, every `thinking` and `redacted_thinking` block after the text's first appearance is deleted too.